The `examples/mdm` folder of the anthropics/claude-code GitHub repository contains MDM (mobile device management) deployment templates for Claude Code settings. They are for distributing settings as enterprise-managed policy through Jamf, Iru (Kandji), Intune or Group Policy. The README in `examples/settings` refers to this folder by the relative path `../mdm`.